Directing engineering investment to the places where Cresta creates the most durable customer value was possible, in one Cresta executive's view, because Anthropic supplies a strong, general-purpose foundation for agentic software development. The remark concerned a company that built its Conductor agent builder on the Claude Agent SDK, and it appeared in Anthropic's "How startups build with Claude" series in October 2026. The speaker was Xiangru Chen, Cresta's VP of Engineering.